An app that joins Zoom meetings outside its own account will need one of two credentials: an App Privilege Token, abbreviated OBF, or a ZAK token. This requirement is labeled March 2026 and is flagged as important for developers using the Zoom Meeting SDK for Web. The warning comes from `zoom-meeting-sdk-web`, a skill in the partner-built Zoom plugin that Anthropic's knowledge-work-plugins repository on GitHub contains.